**What will the MCP Agents Interest Group actually decide?**

The Agents Interest Group of the Model Context Protocol (MCP) evaluates which remaining gaps for agent-backed systems require protocol support. Its evidence comes from production use cases and prototypes. Working from that evidence, the group will make recommendations along three possible lines: how to evolve the protocol, how to create additional extensions, or documentation of how existing MCP primitives should be used consistently. New protocol features are therefore only one possible result. If the primitives that MCP already has turn out to be sufficient, the group's work is to document how.